**5-minute cache expiry and prefix size**

A 5-minute prompt cache expiry costs more or less depending on how large the cached prefix has grown when the pause happens. In Anthropic's Claude Sonnet 5.5 triage runs with 5% of turns paused, the randomly drawn pauses fell on small prefixes. The 5-minute setting ranged from 2% cheaper to 12% dearer than the 1-hour setting across three runs. Re-billing each 5-minute session's own tokens at 1-hour cache prices narrowed the gap to about 1% more.